A request that worked yesterday starts failing on the Claude API after someone changes the model name, and the error is about the thinking type. The quickest check is to ask the platform which type values the new model takes. The Models API answers that question for each Claude model, so nothing has to be guessed from the model's name. The field to read while debugging is `capabilities.thinking.types`.